**How a question gets matched to a stored passage by meaning**

A recipe app holds a collection of cooking notes, and a user asks what to make with fish and olive oil. To answer, the app turns each note into an embedding (a vector that represents the text's meaning) with a Voyage AI model such as `voyage-4`, then does the same for the question. With notes and question in one vector space, the app measures distance and returns the note that lies closest. That final comparison is a nearest neighbor search, and the whole sequence is called semantic search or retrieval.